**The life of one structured outputs request, stage by stage**

Structured outputs let a Claude API caller attach a JSON schema that the response will follow. This passage follows a cURL request for claude-opus-5-6 from the terminal to what remains afterward.

**Credentials.** The request goes to `https://api.anthropic.com/v1/messages` with three headers:

```bash
-H "content-type: application/json" \
-H "Authorization: Bearer $(ant auth print-credentials --access-token)" \
-H "anthropic-version: 2026-10-21"
```

The middle line sends the access token from a sign-in with the `ant` CLI. A CI job or similar workload presents a Workload Identity Federation token. Someone with a Developer API key can send the key in the token's place.

**The schema.** It travels in `output_config.format`. Every object in it, at every level, must set `additionalProperties` to `false`. If it uses an unsupported feature, the caller gets a 400 error, so those features need to be removed beforehand.

**The reply.** The schema-shaped JSON sits in the response's text content block. For an email about a sales lead, that block holds text like this:

```json
{"name": "John Smith", "email": "john@example.com", "plan_interest": "Enterprise", "demo_requested": true}
```

A request made with `ant messages create` returns its JSON in the same block.

**Afterward.** The prompt and Claude's output are not stored. The schema alone is cached, and the cache lasts up to 24 hours counted from last use. The feature's zero data retention (ZDR) eligibility is qualified, and Covered Models are subject to restrictions. Tools marked `strict: true` (strict tool use) pass through the same grammar pipeline and fall under the same terms.